Access Transparency can be turned on for a Claude Platform workspace as a result of attaching a customer-managed key (CMEK), the key from your own key management service that Anthropic uses to encrypt your data. You can't turn Access Transparency off. Consider this before you attach a key, because the attachment itself is also permanent and the key can't be detached afterward.